**Q: Can I show users a brief "here's what I'm doing now" line while Claude thinks, instead of a whole summary?**

Yes, with thinking titles. They are short status lines that tell your users what Claude is working on during thinking. The feature is in beta and works on Claude 4 and later models.

Three things go into the request. It must be a streaming request, it must carry the `thinking-display-titles-2026-12-01` beta header, and it must set `thinking.display` to `"titles"`. This fragment shows only that field:

```json
{
  "thinking": { "display": "titles" }
}
```

Titles come in place of the thinking summary, so build that request's interface around the status lines.